**"The last run didn't start because its repository or branch wasn't available."**

When this warning shows under **History** for a Claude Code cloud scheduled task (research preview), there are two checks to make. On GitHub, confirm that every repository in the task has the branch the run starts from. Then confirm that your GitHub access extends to each of those repositories, and if your GitHub connection has expired, reconnect it.